**Giving Claude access to Google email, and confirming it worked**

Access to your Google email starts with a Google sign-in in which you grant the permissions requested. You reach that sign-in from the Connectors directory (claude.ai/customize/connectors) by opening the **Gmail** page and selecting its button, which may read **Connect**, **Connect to Claude** or **Add**. To confirm success, check claude.ai/customize/connectors/yours: an entry for Gmail without a **Connect** button means the Gmail connector is connected. Team and Enterprise members see Gmail only after an Owner or Primary Owner enables it.